**Q: An employee lost their laptop. If I call the sign-out endpoint in the Claude Enterprise Admin API, does it kill only their browser login, or everything?**

It covers every browser and device. `POST /v1/organizations/users/{user_id}/sign_out`, in beta for Claude Enterprise organizations, ends all of the person's sign-in sessions. It also ends every trusted device, meaning each browser, computer, or phone that they registered as trusted for sensitive actions. They have to register each one again afterward.

The key needs the `write:members` scope. With the Python SDK, which sends the required beta header for you:

```python
client = anthropic.Anthropic()

user = client.beta.organization.users.sign_out("user_01AbCdEfGhIjKlMnOpQrSt")

print(f"id: {user.id}")
```

The member isn't removed and can sign in again right away.